**Q: I'm new here. I figured the Claude API and the claude.ai chat interface took the same number of images at once. An older Claude Cookbook guide seems to say otherwise. What were the numbers?**

They were different. The evaluation in the Claude Cookbook's Retrieval Augmented Generation (RAG) guide, published July 2, 2024, gave these limits: the Claude API allowed up to 20 images per request, while the claude.ai interface was limited to 5 images per turn.

Those figures came from the Claude 3-era documentation that the guide used as its knowledge base, so they describe the limits at that time. By those numbers, a set of 12 images fit in a single API request but exceeded what claude.ai accepted in one turn.